**Finding out whether the AWS profile is the culprit**

Carlos freelances for several clients and switches AWS profiles all day. With one client's profile, Claude Code fails with `AWS default-chain credential resolve timed out`, and he can't tell whether the tool or the profile is at fault.

The message means the AWS default credential provider chain gave no credentials within 60 seconds. A direct test separates the two suspects. In the same shell, with the same `AWS_PROFILE` that Claude Code uses, he runs:

```bash
aws sts get-caller-identity
```

If this command also hangs, the profile needs fixing. A `credential_process` command that prompts interactively is a common cause.

Carlos should also complete any sign-in step before he starts Claude Code, for example:

```bash
aws sso login --profile myprofile
```

If his sign-in legitimately needs more than 60 seconds, `CLAUDE_CODE_AWS_CHAIN_RESOLVE_TIMEOUT_MS` raises the limit, in milliseconds.